**Approving, denying or canceling a Zoom registration**

Three actions can be applied to someone registered for a Zoom meeting: `approve`, `deny` and `cancel`. The chosen one goes in an `action` field, and the person is identified by ID in an object inside a `registrants` array. An approval body therefore looks like this:

```javascript
{
  action: 'approve',
  registrants: [{ id: registrantId }]
}
```

According to the Zoom plugin's Meeting Automation guide, the body is sent to the Zoom REST API with `PUT https://api.zoom.us/v2/meetings/{meetingId}/registrants/status`.